**Decision guide: which Claude Code release brought the change that you need?**

Match your situation to a release among Claude Code 2.1.224 to 2.1.228.

**You want to install plugins on a machine that has neither git nor npm.** Use 2.1.224 or later, which has the `archive` plugin source. It fetches a zip over HTTPS, and you may pin the download with a SHA-256 value if you choose.

**You use Bedrock and the inference profile derived from `AWS_REGION` is not the one you want.** Version 2.1.224 is again the starting point. Setting the environment variable `ANTHROPIC_BEDROCK_REGION_PREFIX` makes Claude Code prefer a specific cross-region inference profile instead.

**You want the Write tool to replace an existing file without a prior read.** This needs 2.1.228 and also depends on the model. That release aligned Write with the Edit tool's rules, allowing newer models to overwrite a file that they haven't read in the current session. Older models must still read the file first. The changelog entry does not say which model versions fall into each group.

**You are deciding whether to share a transcript through the feedback survey.** From 2.1.224, consenting uploads more than before. The share also includes the model settings of the last request, namely the system prompt, the tool definitions and the model parameters. The system prompt contains your `CLAUDE.md` instructions, so those are part of the upload. Secrets continue to be redacted, and if the share is too large, these added fields are the first to be dropped.